**Q: I've got an agent ID from Claude Managed Agents and a spare server. What are the steps, in order, to make that server run the agent's tools?**

On the Claude API with the `ant` worker, and a Linux or macOS server that has `/bin/bash`, do this:

1. Create a self-hosted environment, in the Claude Console or through the API.
2. Generate its environment key in the Console.
3. On the server, export `ANTHROPIC_ENVIRONMENT_KEY` and `ANTHROPIC_ENVIRONMENT_ID`, then install the `ant` CLI.
4. Start the worker with `ant beta:worker poll`.
5. From your own machine, using your Claude API key, read the queue stats and confirm that `workers_polling` is at least 1.

Keep the API key off the server, where tool calls could read it. The feature, self-hosted sandboxes, is in beta under the header `managed-agents-2026-04-01`.